**Keeping `@` file mentions as plain text**

*When I type `@` and a filename in Claude Code, it pulls the file's contents in. I put `CLAUDE_CODE_DISABLE_ATTACHMENTS` in my project settings to stop that, and nothing changed. Why?*

You picked the right variable but the wrong place. Claude Code ignores `CLAUDE_CODE_DISABLE_ATTACHMENTS` in project and local settings. Set it to `1` somewhere else, such as the shell that launches Claude Code:

```bash
export CLAUDE_CODE_DISABLE_ATTACHMENTS=1
claude
```

With the value `1` in effect, attachment processing is disabled. A file mention written with `@` syntax is sent as plain text and is no longer expanded into the file's content.